An agricultural co-op's developer wants a printed list of every build of a plugin with its manifest version. She has started writing a `while` loop to request one batch after another and stitch the results together.

With Anthropic's Python SDK, that loop is unnecessary. The Plugins API for Claude Enterprise exposes a plugin's version history through `client.organization.plugins.versions.list`, and iterating over the returned object fetches further pages automatically whenever they are needed:

```python
client = anthropic.Anthropic()

versions = client.organization.plugins.versions.list(
    "plugin_01Hq3vX8kZcN2mB7pR4tY9wL", limit=50
)

for version in versions:
    print(f"{version.id}: {version.manifest_version}")
```

The first argument is the plugin ID. `limit=50` does not cut the loop off at 50 items, because iteration continues onto later pages. Each item exposes fields such as `version.id` and `version.manifest_version`, newest first. The call requires an Enterprise Admin API key with the `read:plugins` scope.